**Whether a role gains newly launched features**

Some groups in a Claude Enterprise organization should receive new features as they arrive, while others should have a list that an admin chose by hand. For automatic additions at launch, set the group's custom role to "All generally available" or "All capabilities." For a role limited to the capabilities someone has picked, the setting is "Only selected." Custom roles apply only to members whose role is "Custom."